An intern asked to check an AI-drafted results note wonders which documents it was supposed to rest on. For the earnings command in the equity-research plugin of Anthropic's anthropics/financial-services repository, the data collection stage names five. Claude is told to search for the latest version of each: the earnings release (the company's press release), the 10-Q quarterly filing from SEC EDGAR, the earnings call transcript, the investor presentation or supplemental materials, and consensus estimates from Bloomberg/FactSet. The intern can use that list when reviewing. The command's report template also ends with a sources section that links the release, the Form 10-Q and the transcript, and gives consensus estimates as "Bloomberg as of [date]".